Two customers of a house-cleaning booking app are both named Alice. The developer gives each customer a place for third-party logins and worries about telling the two apart later.

In Claude Managed Agents (beta, header `managed-agents-2026-04-01`), that place is a vault, the collection of credentials associated with one end user. Besides a `display_name`, it takes optional `metadata` (`Metadata` in C# and Go), which exists for mapping the vault back to your own user records. In Python:

```python
vault = client.beta.vaults.create(
    display_name="Alice",
    metadata={"external_user_id": "usr_abc123"},
)
print(vault.id)  # "vlt_01ABC..."
```

The call returns the full vault record: `type`, an `id` such as `"vlt_01ABC..."`, `display_name`, `metadata`, `created_at`, `updated_at` and `archived_at`, which is `null` on a freshly created vault. The second Alice gets her own vault with a different `external_user_id`, so the app's identifier separates the two even though the display names match.